**Q: The key I need to replace was created at the tenant level in Claude for Government. Where do I manage it? I can't find an "Admin API keys" page there.**

A tenant administrator handles it in the tenant admin portal, at **Settings > Admin API keys**. If the portal shows **Settings > Compliance API keys** instead, use that page.

The steps match those in the organization admin portal. To rotate without interruption, create a new key with the same read choices, switch the tool to it, confirm that data still arrives, and revoke the old key. To revoke, find the key by the last characters in its **Key** column, click **Revoke** in its row, and click **Revoke** in the dialog.